`name`, a field of each `mcp_servers` entry in the Messages API's beta MCP connector, ties a Model Context Protocol (MCP) server to its tool configuration. Exactly one MCP toolset in the `tools` array must reference it, using `mcp_server_name`. In these Python arguments, `example-mcp` appears once on each side:

```python
mcp_servers=[
    {
        "type": "url",
        "url": "https://example-server.modelcontextprotocol.io/sse",
        "name": "example-mcp",
    }
],
tools=[{"type": "mcp_toolset", "mcp_server_name": "example-mcp"}],
```